To trace when a secret used by the Claude Code agent proxy was added, edited, swapped or removed, an auditor looks at four kinds of event in the Compliance API's list of activities (`GET /v1/compliance/activities`). Each step appears under its own `type` value:

- Adding a credential: `ccr_agent_proxy_credential_created`
- Removing it: `ccr_agent_proxy_credential_deleted`
- Replacing its secret material: `ccr_agent_proxy_credential_rotated`
- Changing its display name or allowed host patterns: `ccr_agent_proxy_credential_updated`

All four carry a `credential_id` and a `profile_id`, the latter naming the agent proxy profile that the credential belongs to.